**Q: I want to attribute Claude Code spend per session and per model. What does the cost metric look like, and which labels come with it?**

Claude Code's OpenTelemetry output includes a metric named `claude_code.cost.usage`. As shown in Kashyap Coimbatore Murali's Claude Code ROI guide (anthropics/claude-code-monitoring-guide), its descriptor is:

```
descriptor: {
  name: 'claude_code.cost.usage',
  type: 'COUNTER',
  description: 'Cost of the Claude Code session',
  unit: 'USD',
  valueType: 1
}
```

It is a counter measured in US dollars. Each data point carries three attributes, `user.id`, `session.id` and `model`, which cover both breakdowns you want. The guide's sample point has the model `claude-4-sonnet-20250514` and a value of 0.000297. Separately, the resource attributes identify the emitter: `service.name` is `claude-code`, and `service.version` holds a version, `1.0.17` in that sample.